**Q: Okay, so Claude came back and asked to use one of my MCP server's tools. Do I have to build the request message to the server by hand? I'm using Python with a wrapper class around the session.**

You don't. The client session from the Model Context Protocol (MCP) Python SDK handles the communication details. Your wrapper class only passes the tool name and a dictionary of input parameters to the session's `call_tool()`. This is the method from the Claude Academy course "Claude with Amazon Bedrock", where `self.session()` returns the client session:

```python
async def call_tool(
    self, tool_name: str, tool_input: dict
) -> types.CallToolResult | None:
    return await self.session().call_tool(tool_name, tool_input)
```

The method is asynchronous, and its declared return type is `types.CallToolResult | None`.